Keel, the Claude marketplace plugin for building and backtesting strategies on Hyperliquid crypto perpetual futures, lists more than its strategy, component, library and backtest tools. Its marketplace page also names these six:

```
keel_status
keel_plan_status
keel_ownership_status
keel_doctor
keel_help
keel_feedback
```

Three of the six names end in `status`. The page gives the names without describing what each tool does.